Will capacity arranged for Claude Haiku 4.5 still apply after an upgrade to Claude Haiku 5.5? For organizations whose arrangement is a commitment on the older model, the answer is no, and capacity for the new model has to be worked out on its own, apart from the code checklist. The commitment in question is Priority Tier, which Claude Haiku 5.5 does not offer.